**Does a late async tool result need its own message, or does it ride along with something else?**

Look at Claude's last response. A late result, in the Claude API's async tools, is a `tool_result` for a call you previously answered as running.

If the last response contained tool calls, the late result goes in the same `user` message that answers those calls.

If the last response ended the turn, the late result can make up the entire message, with no text alongside it. The exception is an empty response, one whose `content` has no blocks, which you leave out of `messages` and handle separately.

A response with a server tool call or MCP connector call that has no result yet follows separate rules.